**The code execution tool entry when resuming**

The code execution tool entry, `{"type": "code_execution_20260120", "name": "code_execution"}`, turns on the container in which Claude's code runs. Programmatic tool calling on the Claude API needs this version or a later one. The entry is needed beyond the first request: paused code resumes only if the entry is still in `tools` on the request that returns the tool result. The custom tool definitions on that request matter too, since they are what Claude and the running code can use for the rest of the turn. Send the original request's `tools` array unchanged.